**Deep listening in Anthropic's Enterprise AI Transformation Guide for Retail**

Deep listening is the starting point that Anthropic's Enterprise AI Transformation Guide for Retail attributes to the most successful AI transformations, in contrast to technology evangelism. It means asking teams about their biggest frustrations and broken processes. The guide argues that this builds trust and ensures the AI strategy addresses real needs. Category managers become advocates when AI targets the manual spreadsheet work that keeps them from strategic assortment planning, and customer service representatives champion tools that handle repetitive order status inquiries so they can focus on complex customer issues.